# How to prove that a Claude prompt is being cached (Python SDK)

Prompt caching stores a prompt prefix so that later Claude API requests can read it cheaply. Because a too-short prompt fails silently, test before shipping. This script sends one request twice, using automatic caching (a top-level `cache_control`):

```python
import anthropic

client = anthropic.Anthropic()
style_guide = open("style_guide.txt").read()

for attempt in range(2):
    response = client.messages.create(
        model="claude-opus-5-6",
        max_tokens=1024,
        cache_control={"type": "ephemeral"},
        system=style_guide,
        messages=[{"role": "user", "content": "List the rules for headlines."}],
    )
    print(response.usage.model_dump_json())
```

1. **Keep the type as written.** `ephemeral` is the only cache type supported.
2. **Run the calls in sequence.** An entry exists only once the first response has started. Firing both calls together forgoes the hit, and the same applies to parallel production traffic: send one request, wait for its response, then release the rest.
3. **Don't pause too long.** Entries live 5 minutes unless the 1-hour duration is set.
4. **Read the usage.** `cache_creation_input_tokens` counts tokens written, and `cache_read_input_tokens` counts tokens read. A working setup shows a write first and a read second.
5. **Treat two zeros as "not cached."** The API processes a prompt under the model's minimum (512 tokens for Claude Opus 5.6) normally and raises no error, even though it was marked. Shortness is the likely cause.
6. **Consider adding content.** If the prompt is reused often and falls only slightly short, expanding it to the minimum can lower total cost, because cache reads are much cheaper than uncached input tokens.